### Got `baa_confirmation_required`. Now what?

*Both storage fields are set and the request looks right to me, but that's what comes back. Is there a parameter I'm missing?*

Move to the Claude Console. When the Claude Platform Admin API request that creates an Enterprise Frontier Safeguards (EFS) workspace returns `baa_confirmation_required`, the workspace should be created in the Console instead of through the API.

Open the Workspaces page and follow **Create workspace**. Select **Enterprise Frontier Safeguards**, choose your bucket for both storage settings, and choose your customer-managed key if you use one.

BAA stands for Business Associate Agreement. EFS isn't covered under your BAA with Anthropic and isn't a HIPAA-eligible service, so protected health information must not be sent to the workspace, whichever way it's created.